Giving companies the confidence to bring Claude into their most sensitive and valuable work is what Anthropic builds it for, and HCLTech manages systems of that kind for banks, hospitals, telecom companies and manufacturers. This statement appeared in the HCLTech partnership announcement of October 21, 2026, opening with the line "AI can only be as useful as it is trustworthy." The speaker was Anthropic's Co-founder and President, Daniela Amodei.